Qonto's operator agent is an AI agent inside the Qonto banking and bookkeeping app that runs on Claude and takes on high-frequency admin work such as transfers and invoicing. Anthropic's case study on Qonto gives the example of one solo entrepreneur who handed it two or three new clients a day. The agent did client creation and invoice drafting in one go, which gave him back half a day of admin every month.